**Running more than one scheduled prompt in a Claude Code session**

Suppose your `loop.md` already looks after a release branch and you also want CI checked. Adding a second task entry to the file won't work, because `loop.md` defines a single default prompt for bare `/loop` and not a list of tasks. Schedule the extra work by asking Claude directly, or pass the prompt on the command line in the form `/loop <prompt>`, for example `/loop check whether CI passed and address any review comments`.